**Resume from the store: the temporary config directory**

Resuming from a `SessionStore`, the Claude Agent SDK adapter that mirrors transcripts to external storage, runs through a temporary config directory whenever the store returns a transcript. The SDK writes that transcript into the directory, starts the subprocess with `CLAUDE_CONFIG_DIR` pointing there, and deletes the directory when the run ends. The local transcript written during the run goes with it, so the store holds the only durable copy. This applies to both TypeScript and Python.